Kwame is organizing a family reunion. His younger relatives want his great-aunt's stew recipe on their phones, while his father wants a sheet of paper to pin above the stove. Kwame expected to lay the recipe out twice by hand.

Claude can create the same content in more than one format, chosen by how it will be used. For the relatives, Kwame asks Claude for an HTML artifact, an interactive page meant for digital sharing, then shares it and sends the link. For his father, he asks Claude for a PDF, the format to request when something needs to be printed or downloaded. One condition applies to the link: whether and how an artifact can be shared depends on Kwame's Claude plan.